A contractor joins a project that posts automated messages into Zoom chat, and on her first morning she wants one trustworthy list of the calls the bot can make. Her team uses the Zoom plugin, a partner-built Claude plugin kept in Anthropic's knowledge-work-plugins GitHub repository. The plugin helps with planning, building and debugging Zoom integrations.

The list she needs is inside the plugin's rest-api skill, at `partner-built/zoom-plugin/skills/rest-api/references/chatbot.md`. That file describes itself as the "Authoritative endpoint inventory for Chatbot." An endpoint inventory is a catalog of each HTTP method and path an API offers. The file can act as that authority because it mirrors the official Zoom API Hub OpenAPI document for the Chatbot product area. She opens it, reads the table of methods, paths, summaries and operation IDs, and has the Zoom Chatbot API surface in front of her.